**Q: Claude Console org here. I can list users and send invites through the Admin API. Can I use groups and custom roles too?**

No. The group endpoints (`/v1/organizations/rbac_groups`) and the custom-role endpoints (`/v1/organizations/rbac_roles`) exist only for Claude Enterprise (claude.ai) organizations, so a Claude Console (Claude Platform) organization has no access to them.

Your user and invite calls work because those endpoints are shared: `/v1/organizations/users` and `/v1/organizations/invites` are the same Admin API endpoints for both organization types. The two types still authenticate with different Admin API keys, and Claude Enterprise has its own organization roles. On the Claude Enterprise side, groups can be read and changed through the API, while custom roles can only be read.